`agent` and `session` are two resources in Claude Managed Agents (beta), and vaults let them carry different jobs. A vault is one end user's set of third-party credentials, and the reference to it is passed per session. The `agent` resource can therefore represent the product, while each `session` resource represents work done for an individual user. Vaults also mean the application does not lose track of which end user an agent acted on behalf of.